Years of habit led a DevOps engineer at a nursing-home operator to set up a shared workstation so that nobody logs in to Claude: credentials come from an environment variable or a helper setting. The security lead asks whether sessions on that machine pick up the organization's health-data setting.

They don't. A Claude Code session that authenticates with `ANTHROPIC_AUTH_TOKEN` or `apiKeyHelper`, on a computer with no Claude Enterprise sign-in, isn't eligible for the HIPAA configuration. Claude Code remains usable there, but without the configuration. To be eligible, developers sign in with a Claude Enterprise account and Claude Code connects directly to the Claude API; `/status` then shows `Login method` as `Claude Enterprise account`. The security lead can also use managed settings to block credentials set with `ANTHROPIC_API_KEY`, `ANTHROPIC_AUTH_TOKEN`, or `apiKeyHelper`.